**Running a Claude Code hook command in PowerShell**

On a Windows machine with Git Bash installed, Claude Code passes command hooks to Git Bash by default; without Git Bash, it uses PowerShell. To pick PowerShell explicitly, set the handler's `shell` field to `"powershell"`. There is no need for `CLAUDE_CODE_USE_POWERSHELL_TOOL`, because the hook launches PowerShell directly. The other accepted value, `"bash"`, gives Git Bash on Windows and `sh` on macOS and Linux. An `args` list on the same handler makes Claude Code disregard the choice.

```json
{
  "type": "command",
  "command": "echo 'Hook ran'",
  "shell": "powershell"
}
```